**Flagged commands in the Manual mode review**

A flagged command is one that the inference provider's review marks during a Claude tab session in **Manual** mode. In Claude Desktop 19.39161.1 or later on Claude Platform on AWS, a flagged command doesn't run, and Claude doesn't ask the user about it. The provider reviews Claude's shell commands and the sub-agents that Claude starts, and no Claude Desktop setting turns the review off.